The `scripts/` folder and several Markdown files can sit next to `SKILL.md` in a complete Agent Skill directory. In this possible layout for a PDF Skill, Claude loads `SKILL.md` when the Skill is triggered and loads the other three Markdown files as needed. The utility script `analyze_form.py` is run, not loaded.

```text
pdf/
  SKILL.md            main instructions
  FORMS.md            form-filling guide
  reference.md        API reference
  examples.md         usage examples
  scripts/
    analyze_form.py   utility script
    fill_form.py      form filling script
    validate.py       validation script
```